The Claude page in the Google Cloud console is the entry point to the Claude Console for Claude Models on Google Cloud (Anthropic managed). On that page, click **Open Claude Console** to reach your Anthropic organization. This route takes the place of email sign-in, which the product doesn't offer for that organization. Among the three predefined IAM roles, opening the Claude Console requires `roles/claude.admin` on the project.